**Q: Once I've told Claude which fonts and patterns to avoid, the sameness problem is solved, isn't it?**

Not according to Anthropic's authors. In "Improving frontend design through Skills" (November 12, 2025, with no Claude model version named), they explained that even with explicit instructions to avoid certain patterns, the model can default to other common choices, such as Space Grotesk for typography. They describe this as converging to a different local maximum. To prevent it, their `<frontend_aesthetics>` design prompt closes with a request for variation:

```
Vary between light and dark themes, different fonts, different aesthetics. You still tend to converge on common choices (Space Grotesk, for example) across generations. Avoid this: it is critical that you think outside the box!
```